**Q: What does the Axe Accessibility plugin cover right now?**

Deque's Axe Accessibility plugin for Claude currently powers two things, per its marketplace listing. The first is the Axe MCP Server workflow written as scan -> remediate -> verify: scan for accessibility issues, remediate them, then verify the result. The second is a set of guided tests that run on request, covering keyboard access, interactive elements and modal dialogs. The listing uses the word "currently" and adds that the plugin is "expanding over time," so this describes its present scope rather than a fixed limit.